**Q: We're announcing a price increase next month and also publishing a page comparing us with a rival. What tone would the brand-review skill in Anthropic's Marketing plugin look for?**

A price increase falls under what the skill's tone-by-situation guide calls bad news, a category that also includes deprecations. The recommended tone there is honest, respectful and solution-oriented. For the competitive comparison, the guide asks for writing that is confident but fair, fact-based and not disparaging.

Onboarding has its own entry in that guide as well: content for that situation should be welcoming, encouraging and clear.